**Announcing a break does not soften the review**

Users whose configurations stop working pay the same price whether or not the break was labelled in advance. So when an author marks a pull request with `!` in its title or adds a `BREAKING CHANGE:` note, the finding stays at the highest severity and comes with a description of how to make the change compatibly. The decision to ship anyway belongs to the maintainers, and review exists to keep that from being the easy route. The Anthropic Terraform provider states this policy in its REVIEW.md.